**`401 Unauthorized` from the Zoom MCP endpoint**

`401 Unauthorized` is the first entry in the error reference of the `zoom-mcp` skill, part of the partner-built Zoom plugin for Claude. It means the bearer token was missing or the endpoint rejected it. The listed fix has two steps: set the `ZOOM_MCP_ACCESS_TOKEN` environment variable, then restart Claude or re-enable the plugin.

```bash
export ZOOM_MCP_ACCESS_TOKEN="your_zoom_user_oauth_access_token"
```